**Which column counts what in a Claude spend export**

Extended thinking tokens are counted with the rest of what Claude generates in a response, in the column `total_completion_tokens`. Everything sent in, such as tool definitions, user messages, earlier conversation history and system prompts, goes into `total_prompt_tokens`. The number of individual API calls, where a message from a user or app plus its response makes one request, is `total_requests`. All three columns belong to the spend report CSV that Claude Team and Enterprise organizations export from Analytics.